The author of a spreadsheet add-in keeps dependencies to a minimum and asks how much work it is to read Claude's incremental replies using only an HTTP library.

Anthropic advises using the client SDKs for streaming mode. A direct integration with the Claude Messages API is possible, but it must handle the server-sent events itself after setting `"stream": true`. The stream has this order:

1. One `message_start` event.
2. Potentially multiple content blocks. Each has a `content_block_start`, potentially multiple `content_block_delta` events and a `content_block_stop`.
3. One or more `message_delta` events.
4. One `message_stop` event.

The add-in must also tolerate `ping` events anywhere in the response, occasional `error` events and event types that it does not recognize. One platform exception matters for such a parser: Amazon Bedrock's `bedrock-runtime` endpoint does not stream plain server-sent events.